Halfway through editing a podcast clip on Monday, Owen has to stop for the day. On Thursday he opens a fresh conversation with Claude and wonders whether his work is gone. With the Cardboard video editor plugin, it is not tied to that one conversation. Cardboard saves projects to the user's Cardboard account, so Owen can pick the project up in any chat, including the new one. He continues refining the clip there, and when he is done he can export it as a 4K MP4 file. The plugin's tool list includes `list_projects` and `export_video`, names that match finding a saved project and producing the final file.